A commodities analyst at a hedge fund spends each morning switching between written research, analyst notes and data series before she can say anything useful about crude or natural gas. She uses Claude for drafting and wants it to reach that material directly.

The Energy Aspects plugin in the Claude marketplace addresses this. Its listing is at claude.com/marketplace/plugins/energy-aspects, described as a way to "Access Energy Aspects' energy market research and data." The plugin gives AI agents direct access to three kinds of material: research reports, real-time analyst commentary, and timeseries data, meaning figures recorded over time. Its coverage spans oil, gas, power, and related markets, so crude and natural gas both fall within its scope. To set it up, she opens the listing and selects "Add to Claude."